If a design has Claude use web search, web fetch, code execution or the advisor tool, Amazon Bedrock's `bedrock-runtime` endpoint cannot serve it, because these server-side tools are absent there. A design built on programmatic tool calling, the MCP connector or Agent Skills is ruled out too; that group is called agent infrastructure. Claude Managed Agents is likewise not offered on `bedrock-runtime`.